**Eight characters are not enough**

A home-brewing supply shop's verifier trusts a public key whenever the first eight hex digits of its hash look familiar. The maintainer wants a stronger comparison.

For the beta Access Transparency transparency log, those eight digits are the `key_hash`, a selector that is not an identity. The full value is the fingerprint: 64 lowercase hex digits, the SHA-256 of the key's DER `SubjectPublicKeyInfo`. Anthropic publishes these fingerprints outside the API.

The ECDSA P-256 key (`ecdsa_p256_sha256`):

```text
1dff5fe420d49743fe444a04fc17f818eea856699dec2ebbc24df15602c74a58
```

The ML-DSA-65 key (`ml_dsa_65`), which signs from 2027-02-05:

```text
acf4766bb0f726acbfadbd97c1234eaafdc2ff8442dbc7e56f4b8ac8528d336a
```

To check a key from `GET /v1/compliance/transparency_log/keys`, decode its base64 `public_key`, hash the resulting bytes with SHA-256, and compare all 64 digits with the matching line above.